Refresh tokens aren't part of the starting setup for an app created for signing in with Claude, a Beta Service. Out of the four sign-in scopes, only `openid`, `email` and `profile` are on from the start. An app that wants a refresh token representing its other requested scopes needs a settings change first: **Offline access** must be turned on under the **Permissions** tab of the app. After that step, the scope to include in the authorization request is `offline_access`.